The Feature Development Plugin from Anthropic (`plugins/feature-dev`) rests on the view that building features requires more than writing code. Its README names four practices: understand the codebase before making changes, ask questions to clarify ambiguous requirements, design thoughtfully before implementing, and review for quality after building. The plugin embeds these practices in a structured workflow that runs when the user enters the `/feature-dev` command.